**Deciding when to start a new session with Claude**

A one-line follow-up late in a long chat carries all the earlier material along with it. Anyone weighing whether to keep going or open a fresh session with Claude should make that choice deliberately, with token use in mind. The reason lies in how conversations work: each turn re-sends the whole context window, the size-limited space containing what Claude has been given so far.